**Q: I've used the Claude in Chrome extension for a while. My understanding is that Cowork's new browser doesn't replace it and my setup stays as it is. Correct?**

Correct. If you already use Claude in Chrome, the extension that gives Claude access to your own browser, it keeps working and stays your default in Claude Cowork. People who don't already use the extension get the other behavior: Claude uses the built-in browser, a separate browser in the Claude desktop app that Anthropic announced on August 26, 2026. Neither default is fixed. You can switch between the two at any time in Settings → Cowork → Preferred browser.